The supported model list for Claude Managed Agents (beta) has twenty entries:

- Fable: `claude-fable-5-2`, `claude-fable-5-1`, `claude-fable-5`
- Mythos: `claude-mythos-5-2`, `claude-mythos-5-1`, `claude-mythos-5`, `claude-mythos-preview`
- Opus: `claude-opus-5-6`, `claude-opus-5-5`, `claude-opus-5`, `claude-opus-4-8`, `claude-opus-4-7`, `claude-opus-4-6`, `claude-opus-4-5-20251101`
- Sonnet: `claude-sonnet-5-6`, `claude-sonnet-5-5`, `claude-sonnet-5`, `claude-sonnet-4-6`
- Haiku: `claude-haiku-5-5`, `claude-haiku-4-5-20251001`

Only two of these IDs end in a date suffix, namely `claude-opus-4-5-20251101` and `claude-haiku-4-5-20251001`.